Faster time-to-value from AI agents is predicted for organizations that work on technical issues and change management at the same time, compared with organizations that attend to technology alone. For enterprises specifically, the accompanying advice is to put technical integration and data infrastructure first and to approach AI deployment as a systems challenge rather than merely buying software. Both the prediction and the advice belong to the 2026 State of AI Agents Report on claude.com.